BigQuery is the Anthropic marketing team's source of truth, offering granular insights into data from HubSpot, Clay, and Salesforce. Field marketer Adam Ward connected Claude to it via MCP when building his weekly sales digest in Claude Code. He kept the first version simple by beginning with the team's single source of truth for events and webinars, then had Claude add each rep's territory from the CRM and relevant account updates from Slack.